**Creating, changing and deleting RBAC groups from Python**

Changing an existing RBAC (role-based access control) group is a POST to /v1/organizations/rbac_groups/{rbac_group_id}; GET on that path reads the group and DELETE removes it, returning `DeletedRBACGroup`. New groups are made by POST to /v1/organizations/rbac_groups, and a GET there lists them as `SyncPageCursor[RBACGroup]`. Reading, changing and creating each give back an `RBACGroup`. The Anthropic Python SDK gathers these five operations, `update`, `retrieve`, `delete`, `create` and `list`, under `client.organization.rbac_groups`.

```python
current = client.organization.rbac_groups.retrieve(rbac_group_id)
changed = client.organization.rbac_groups.update(rbac_group_id, **params)
```